**I use Claude Code through my Max subscription. Which of Anthropic's privacy explanations applies to me, the consumer one or the business one?**

The consumer one. Anthropic's Privacy Center article titled "How does Anthropic protect the personal data of Claude users?" is written for its consumer products, such as Claude Free, Claude Pro and Claude Max, and it also applies when an account on one of those plans uses Claude Code. What counts here is the plan behind the account, so Claude Code signed in with a Max account falls under the consumer article. Commercial products, such as Claude for Work and the Anthropic API, are handled in a separate article, which is the one to read for those products.